**Worked example: one agent, two repositories, one pushed branch**

A team wants a Claude Managed Agents agent running `claude-opus-5-6` to fix a TypeScript error with both its frontend and backend code in view. GitHub access is in beta, behind the header `managed-agents-2026-04-01`. The example uses the Python SDK.

Assume `agent` already declares the GitHub MCP server at `https://api.githubcopilot.com/mcp/` in `mcp_servers`, along with an `mcp_toolset` for it, and that `environment` exists. That server is what lets the agent create branches, commit changes and push them on the way to a pull request.

The session mounts both codebases, one `github_repository` entry apiece:

```python
session = client.beta.sessions.create(
    agent=agent.id,
    environment_id=environment.id,
    resources=[
        {
            "type": "github_repository",
            "url": "https://github.com/org/frontend",
            "mount_path": "/workspace/frontend",
            "authorization_token": "ghp_your_github_token",
        },
        {
            "type": "github_repository",
            "url": "https://github.com/org/backend",
            "mount_path": "/workspace/backend",
            "authorization_token": "ghp_your_github_token",
        },
    ],
)
```

Each entry names its own URL, directory and token. The same array is called `Resources` in the C# and Go SDKs.

The task itself is an event of type `user.message`, written in ordinary language:

```python
client.beta.sessions.events.send(
    session.id,
    events=[
        {
            "type": "user.message",
            "content": [
                {
                    "type": "text",
                    "text": "Fix the type error in src/utils.ts, commit it to a new branch, and push it.",
                },
            ],
        },
    ],
)
```

That one sentence requests the edit, the commit on a fresh branch and the push. The team can then follow the session event stream to watch and steer the agent while it works.